Someone on a food-truck menu translator's team has written a shell helper that takes "the secret" as its first argument and always places it in `x-api-key`. A new teammate has no API key at hand, so he passes the helper the access token from his `ant auth login` session. (`ant` is the command-line tool for Claude Platform.)

That puts the token in the wrong header. The Claude API keeps `x-api-key` for API keys only. An access token from `ant auth login` travels in the `Authorization` header as a bearer token, which means the word `Bearer` followed by the token.

```bash
# Wrong: an access token is not an API key
-H "x-api-key: $(ant auth print-credentials --access-token)"

# Right
-H "Authorization: Bearer $(ant auth print-credentials --access-token)"
```

The helper has to choose its header by the kind of credential it receives. For CI jobs, use Workload Identity Federation.